**Surely an admin tool gets its own special admin token? I can't find one among the credentials for our self-hosted Claude Managed Agents deployment.**

The deployment's three credentials are the server API key, the inference credential and the environment key, and the admin tool uses the first of them. `cma-server-admin`, the admin CLI that creates environments and their environment keys, holds the server API key. So does the `ant` CLI, and so do your applications. All three use that key to authenticate requests to your server, and setup generates it. Workers are the case to keep apart: a worker that polls the server, including one started with `ant beta:worker`, holds an environment key.